**Suggestion accept rate in Claude Code usage analytics**

The suggestion accept rate, also called the code acceptance rate, is an organization-level metric in Claude Code usage analytics. It reports the percentage of Claude Code suggestions that a team accepts. Reviewing it tells an organization whether its teams find Claude Code's suggestions valuable. On Team and Enterprise plans, the metric sits on the Usage tab under Analytics > Claude Code, which refreshes daily. The analytics are open to Team plan Owners and Primary Owners, to Enterprise Owners, Primary Owners and Admins with a qualifying seat, and to Console users in the Admin, Billing or Developer role.